**Post-incident review: a hook that rewrote a navigation**

**System.** An internal agent used the beta browser toolset in Anthropic's Python SDK. Its driver, `MyBrowser`, was a subclass of `BetaAbstractBrowserToolset20260801`, and a URL policy (the SDK's configurable check on `navigate` calls) limited where Claude could go.

**What happened.** An engineer added a hook to expand the team's short links. Hooks are written by overriding `execute` and calling the parent's version, and this one did so correctly:

```python
class ShortLinkBrowser(MyBrowser):
    def execute(self, context, name, input):
        if name == "navigate":
            input = expand_short_link(input)  # the team's helper
        result = super().execute(context, name, input)
        call_id = context.tool_use.id if context.tool_use else "-"
        log.info("%s %s", call_id, name)
        return result
```

One short link expanded to a site that the policy would have refused, and the browser opened it.

**Cause.** Lines above the `super().execute` call run after the URL policy, the file policy, and the `confirm` approval callback. They're allowed to change the input, but the SDK performs no second check on the new value. The policy had approved the short link and never saw the expanded address.

**Second finding.** The override also made the SDK count every member (each action that Claude can call) as implemented. Claude had been offered members that are on by default and that `MyBrowser` doesn't serve.

**Actions.**

- The hook now tests the expanded address itself and raises `ToolError` to refuse the call when the test fails.
- The `configs` option disables each member that the driver can't serve.